An `apiKeyHelper` is a command that Claude Code runs to fetch the credential for your LLM gateway (the proxy your organization runs to the model provider) instead of reading it from a static environment variable. Configure one when the credential expires on a schedule, when it comes from a vault or SSO command, or when your administrator told you to. A credential that is a fixed string, set once, needs only the credential variable, `ANTHROPIC_AUTH_TOKEN` or `ANTHROPIC_API_KEY`.